# How to run an analysis with the analyzing-financial-statements skill

The analyzing-financial-statements skill is a custom skill in Anthropic's claude-cookbooks repository that calculates financial ratios from company statements. Its SKILL.md file lays out three steps for using it.

**Step 1: Supply the data.** Provide financial statement data, meaning the income statement, balance sheet and cash flow. Any of four formats is accepted:

- CSV with financial line items
- JSON with structured financial statements
- A text description of key financial figures
- Excel files with financial statements

**Step 2: Choose the ratios.** Name the ratios you want calculated, or use "all" to get a comprehensive analysis.

**Step 3: Read the interpretation.** The skill calculates the ratios and provides industry-standard interpretations of them.

Two scripts correspond to the two parts of that last step. `calculate_ratios.py` is the main calculation engine for all financial ratios, and `interpret_ratios.py` provides interpretation and benchmarking.

**What you receive.** The results list the calculated ratios with their values, interpretation and insights, and an Excel report with formatted results. Two further items come with conditions. Industry benchmark comparisons appear when benchmarks are available, and trend analysis appears if you provided multiple periods. Anyone who wants a trend should therefore include more than one period of statements in Step 1.

Excel appears on both sides of the process: it is one of the four input formats, and it is also the format of the report among the results.